**A colleague insists `message_start` repeats for every block Claude streams, and our test fixtures are built that way. Is that right?**

No. A Claude Messages API stream has exactly one `message_start`, at the very beginning, and it carries the message metadata. It also has exactly one `message_stop`, at the very end, which says the message is complete. The events that recur per block are the `content_block_*` ones. A realistic fixture also needs `message_delta`, the message-level update that reports `stop_reason` and usage. Over raw HTTP, the message-level Server-Sent Events look like this, with the content block events omitted:

```
event: message_start
data: {"type":"message_start","message":{"id":"msg_...","type":"message",...}}

event: message_delta
data: {"type":"message_delta","delta":{"stop_reason":"end_turn"},"usage":{"output_tokens":12}}

event: message_stop
data: {"type":"message_stop"}
```